Workload Identity Federation covers Claude API authentication for non-interactive workloads, the ones that run without a person signing in. CI jobs, servers and containers belong in that group. It takes the place of `ant auth login`, the browser-based OAuth sign-in of the Anthropic CLI (`ant`), which is intended for development on your own machine. When resolving credentials, `ant` reads the federation environment variables after an API key, an auth token and a profile named by `--profile` or `ANTHROPIC_PROFILE`, and the first match wins.